Setup has to come before customization in the AI Governance plugin of Anthropic's claude-for-legal repository. When `~/.claude/plugins/config/claude-for-legal/ai-governance-legal/CLAUDE.md` is absent or has leftover `[PLACEHOLDER]` values, the user is told that setup hasn't been run and is directed to `/ai-governance-legal:cold-start-interview`. Reading that config, together with the shared `~/.claude/plugins/config/claude-for-legal/company-profile.md`, is the first step Claude is given in the `/ai-governance-legal:customize` skill, which exists for adjusting a profile the user already has.